**Q: I have good sales numbers but no count of what's on my shelves. Surely the inventory planner in Anthropic's Small Business plugin can still tell me when I'll run out?**

A: No. The inventory-planner skill needs stock on hand to compute days of cover, meaning how long the current stock will last. Velocity, the rate at which an item sells, cannot by itself tell you when the item runs out, so an item with no stock figure is flagged. The reverse gap also matters: without units sold by date there is no velocity and no stockout date, and that item is flagged too. The strictest requirement is the SKU or item ID, which is needed for everything. An item without one cannot be processed at all.